# Which key should download plugin archives?

The Download Plugin Version Archive endpoint of Anthropic's Plugins API (`GET /v1/organizations/plugins/{plugin_id}/versions/{version}/content`) returns the `.zip` of one Plugin Version. Work through these questions before picking a credential for it.

**Does the organization have the API at all?** Only Claude Enterprise organizations do. Claude Platform (Claude Console) organizations are excluded, and so are organizations with HIPAA readiness enabled.

**Which key types are accepted?** There are three combinations of key and scope:

- an Admin API key with `read:plugins`
- an Admin API key with `read:org_audit`
- a Compliance Access Key with `read:compliance_org_data`, a scope accepted only while the Compliance API is enabled

**Will one scope keep members' personal plugins out of reach?** None of the three does. Each can download the files of plugins in members' personal marketplaces, including files that claude.ai's admin settings do not show.

**One organization or several?** Reading across organizations calls for a `read:org_audit` or `read:compliance_org_data` key that was created for all of a parent organization's linked organizations. Such a key names a child organization in the `organization_id` query parameter and can download archives there, personal-marketplace plugins included, provided that child has access to the Plugins API.

Every other key, a `read:plugins` key among them, stays inside its own organization. It may send `organization_id`, but only with its own organization's ID, and naming a different organization produces a 404.

**Does the key belong to an organization?** When a key has no organization of its own, `organization_id` stops being optional and has to be on every request.